Declining every request that the developer's help content does not cover, and answering from that content alone, keeps a customer-help product non-promptable on Claude Platform. If the same product writes an essay or a piece of code when an end customer asks, it is promptable instead. Claude Platform draws the line between these two classifications at what end customers can do. The support assistant is its example of a product that crosses the line through this one decision.